**Q: So our Zoho deals all show recent activity, but none of our open leads have an activity date at all. What is Anthropic's Small Business plugin meant to do when ranking those leads?**

The plugin's `crm-of-record.md` warns about this pattern: Zoho CRM's `Last_Activity_Time` can be null on every open lead while being populated on every deal. Where that holds, the recency and engagement dimensions of the lead score have nothing to rank on, and the scores collapse.

The file gives skills two instructions for that case. They are to say that the signals are empty rather than present the resulting order as a ranking, and they are to lean on the mailbox cross-check.